"Refine" is the fifth and final step in the slash command workflow of the command-development skill, part of Anthropic's plugin-dev toolkit for Claude Code. It lists four tasks: improve the clarity of the prompt, handle edge cases, add examples in comments, and document requirements. The step follows design, file creation, frontmatter and testing.